Suppose the sandbox's violation report in a Python Agent SDK app keeps mentioning `/etc/hosts` and you want those lines hidden. The mapping `{"*": ["/etc/hosts"]}` does that for all commands. Swap `*` for part of a command to narrow the match, and list further strings to match other violation lines. Nothing gets unblocked this way: the sandbox still stops the access and only omits it from the report. Pass the mapping as `ignoreViolations`, whose type is `SandboxIgnoreViolations`.

```python
SandboxIgnoreViolations = dict[str, list[str]]
```